A regulatory affairs specialist is proofreading a protocol and sees that the list of who may join says adults over 18, while the list of who may not join says anyone 18 or younger. The author thought repeating the rule made it clearer.

The NIH/FDA protocol template in the clinical-trial-protocol skill from Anthropic's anthropics/healthcare repository advises against this. Its guidelines for Sections 5.1 Inclusion Criteria and 5.2 Exclusion Criteria say the same criterion should not be listed as both an inclusion and an exclusion criterion. The template's own example matches the draft exactly: "do not state age >18 years old as an inclusion criterion and age ≤18 years old as an exclusion criterion." The specialist keeps the age rule in one list, deletes its mirror image from the other, and checks the remaining items for similar pairs.